**How to Work Through a Month-End Close with the Finance Plugin for Claude**

The Finance plugin for Claude assists with the full close cycle, from booking accruals to generating the P&L (profit and loss statement). The steps below show one way to arrange its skills and slash commands across a close.

**Step 1: Plan the close.** The close-management skill manages the month-end process through task sequencing, dependencies and status tracking. Use it to plan the close calendar, and return to it to track progress or identify blockers.

**Step 2: Book the entries.** Run `/journal-entry` to prepare accruals, fixed asset entries, prepaids and payroll, each with proper debits and credits.

**Step 3: Reconcile.** Run `/reconciliation` to compare general ledger (GL) balances with subledger, bank or third-party balances. The command identifies reconciling items.

**Step 4: Produce the income statement.** The `/income-statement` command generates income statements that include a period-over-period comparison.

**Step 5: Explain the movements.** With `/variance-analysis`, variances are decomposed into their drivers using waterfall analysis.

**Step 6: Prepare compliance workpapers.** Where SOX (Sarbanes-Oxley) testing applies, `/sox-testing` creates SOX compliance testing workpapers.

**Step 7: Get professional review.** The plugin's marketplace listing warns that qualified financial professionals should review all outputs before they are used in reporting or filings. That warning covers the results of every step above, across the plugin's supported work of month-end close, journal entries, reconciliation, statements, variance analysis and SOX audit workflows.